Before the annual planning meeting, a systems architect at a freight company is asked to lay out the options for the dispatch software that has run for many years. He wants a clear way to state the decisions so that colleagues outside engineering can follow them.

Anthropic's Code Modernization Playbook, a guide on claude.com, describes IT and engineering organizations as being "at a crossroads" and names three pairs of choices. The first is to maintain legacy systems or upgrade them. The second is to keep the lights on or allocate engineering resources to migrating the codebase to Python or Java. The third is to stick with a battle-tested monolith, meaning one large application, or take on what the playbook calls the "complex journey" of decomposing it into microservices, which are smaller separate services.

The architect can structure his briefing around those three pairs, applying each to the dispatch system.